**Glossary: terms for session-level configuration in Claude Managed Agents**

**Base agent.** The stored agent from which a session was created. When the session uses `agent_with_overrides`, the create-time form that replaces parts of the configuration for one session, the response's `agent` object displays the overridden values. Its `id` and `version` continue to identify the base agent, which makes the session traceable.

**Coordinator and self copies.** In a multiagent session, overrides apply to the coordinator and to its copies declared as `{type: "self"}`.

**Roster agent referenced by ID.** A member of a multiagent session that session overrides do not reach. It always uses its own as-created configuration, so a `system` override given at creation affects the coordinator and leaves this agent as it was.

**Per-tool web settings.** Options for web search and web fetch, among them `allowed_domains` and `blocked_domains`. They can be revised mid-session through `sessions.update()`, provided the session is `idle`. Revised domain lists apply to the rest of that session.

**Full replacement.** The way `sessions.update()` handles the `tools` and `mcp_servers` arrays: the submitted array takes the place of the old one entirely.

**Policy reversion.** The security hazard of a careless full replacement. If the submitted `tools` array does not keep the toolset's `default_config` and `configs`, along with each custom tool's `permission_policy`, the policy falls back to `always_allow` and the web tools are turned on again. An update meant only to revise a domain list is exposed to this hazard, since it also sends a whole `tools` array.

**`idle`.** The status of a session whose agent has stopped working and awaits input. A `running` session must be interrupted before its tools can be updated; with async tools, that interrupt ends work that may only have been waiting for a call.